Was the application turned down? A developer at a chain of garden centers thinks so. She applied to Anthropic from a link sent by the vendor of the staff training chatbot her company uses, and the page now reads **Setup isn't open for this organization yet**. She is about to ask the vendor for a fresh link and start over.

The status is not a rejection. On an Enterprise Frontier Safeguards (EFS, in beta) application in the Verification Portal, Anthropic's site for applying to programs, it means the company is approved but this particular organization can't accept the terms. Accepting the terms is one of the steps for turning on EFS, so setup can't be completed from here. Her next move is to click **Contact support**. A refusal looks different: the page would show **Not eligible yet**.